Four environment variables can carry the Anthropic IDs into a Python service on Azure Container Apps that calls `claude-opus-5-6` with its managed identity. The rule, organization and service account IDs are read by indexing `os.environ`, the workspace ID with `os.environ.get`. These values and the uncalled function that fetches the Microsoft Entra token (`<APP_ID>` being the audience registration's client ID) are the arguments of `WorkloadIdentityCredentials`.

```python
import os

import anthropic
import requests
from anthropic import WorkloadIdentityCredentials

def fetch_entra_token() -> str:
    response = requests.get(
        os.environ["IDENTITY_ENDPOINT"],
        headers={"X-IDENTITY-HEADER": os.environ["IDENTITY_HEADER"]},
        params={"api-version": "2019-08-01", "resource": "api://<APP_ID>"},
        timeout=5,
    )
    response.raise_for_status()
    return response.json()["access_token"]

credentials = WorkloadIdentityCredentials(
    identity_token_provider=fetch_entra_token,
    federation_rule_id=os.environ["ANTHROPIC_FEDERATION_RULE_ID"],
    organization_id=os.environ["ANTHROPIC_ORGANIZATION_ID"],
    service_account_id=os.environ["ANTHROPIC_SERVICE_ACCOUNT_ID"],
    workspace_id=os.environ.get("ANTHROPIC_WORKSPACE_ID"),
)
client = anthropic.Anthropic(credentials=credentials)

message = client.messages.create(
    model="claude-opus-5-6",
    max_tokens=1024,
    messages=[{"role": "user", "content": "Summarize today's queue."}],
)
```